Description, Discernment, Delegation and Diligence are taught in pairs in the Claude Academy course "AI Fluency for creative work". Delegation is paired with Diligence in one lesson, and that lesson appears under the heading "The Outer Loop". Description is paired with Discernment in an earlier lesson, which the course places under the heading "The Inner Loop".